The list of sandbox skills in Claude Managed Agents on Amazon Bedrock is made by the service, which runs a fixed command in the sandbox to produce it. The service never asks the client to confirm that command. Sandbox skills are the skills in a folder supplied for the session's sandbox through `BetaManagedAgentsSandboxSkillParams`, and the list is given to the model only if the session's agent has the `bash` tool enabled.